A thorough engineer at an event-ticketing startup has loaded a backup into a spare database and now proposes one more step: point a fresh server at it and click around to prove that everything is there. The startup's agents post seating changes through external tools and keep venue maps as uploaded files.

With self-hosted Claude Managed Agents, that extra step is the one to skip. A server started on the second (`_restored`) database would:

- run the turns that were unfinished in the backup again,
- call the startup's inference provider and its MCP servers, which here carry the seating tools,
- possibly delete stored files, since the deployment uses the Files API.

The test is already complete without a server, because a backup passes when it loads with no error. The engineer's remaining task is to delete the `_restored` database.